**The Connectors Directory and connector type**

Claude's Connectors Directory is a place to browse and add connectors, and a tool listed there is connected as a remote connector, meaning that the link goes through the web rather than through a local desktop extension. Because remote connectors work on all Claude surfaces, a tool added from the Connectors Directory can be used on web, mobile, Cowork, Claude Desktop and Claude Code.